Watching a run on a hard algebra problem, a retired actuary named Doreen asks why Claude keeps pausing to write to a file instead of thinking the whole proof through in one go.

The solo skill of the math-proof plugin gives the reason. The task runs as a conversation that can span many messages, and each message has a bounded output allowance. That allowance also covers Claude's private reasoning, and the skill describes it as "far smaller than a hard problem deserves." A message spent entirely on reasoning, with nothing written, gets cut off. Only what has been written is guaranteed to carry into the next message, so unwritten reasoning should be assumed lost. The file Doreen sees, `notes.md` in the run directory, is where Claude puts settled work so that a cut-off message does not take it away.